**Designing a table for files that Claude created**

Amara, a database developer, is defining columns for the spreadsheets and PDFs that Claude builds during chats. Her draft makes every column required and splits each file's identifier into parts.

The Claude Compliance API's Get chat messages endpoint describes these files in a message's `generated_files` list, which covers downloadable files the assistant created via tool use. Each entry has five fields:

- `id`, for example `claude_gen_file_abc123`
- `filename`, the display name
- `md5`, a lowercase hex hash, null when no stored hash is available
- `mime_type`, given when known and otherwise null
- `size_bytes`, null when the file has expired or its size is not recorded

Amara should allow nulls in the last three columns. She should also store `id` whole and stop splitting it, since it is an opaque string whose encoding may change without notice.